**Q: I run long research subagents in Claude Code. If one of them fills up its context, does it compact, or is that only for my main chat?**

Subagents in Claude Code compact automatically. A subagent runs in its own context window, and compaction triggers as that context approaches the auto-compact window. The measurement is the subagent's own context usage, so a long-running worker that reads many files compacts based on what it has accumulated itself.

If you use the `CLAUDE_AUTOCOMPACT_PCT_OVERRIDE` environment variable, note that it isn't limited to the main conversation. Claude Code applies that override to subagents as well.